**Q: What does `claude plugin validate` catch in a `relevance` block? I assumed a full URL like `https://registry.terraform.io` is fine for `hosts`.**

That URL gets rejected. For the `relevance` block that drives plugin suggestions in Claude Code, the checks of `claude plugin validate` include these three:

- Unknown keys under `relevance` and `relevance.signals` are reported as warnings.
- A `relevance` value that isn't an object is flagged.
- A `signals.hosts` entry that includes a scheme, port, or path is rejected.

The `hosts` signal matches hostnames seen in `http://` or `https://` URLs in Bash commands during the session, and each entry must be a bare lowercase hostname:

```json
"signals": { "hosts": ["registry.terraform.io"] }
```

Read the warnings too, since unknown fields are ignored at load time and a misspelled signal name does nothing.